analyzing-financial-statements, a custom skill for Claude in Anthropic's claude-cookbooks repository, lists five profitability ratios and three liquidity ratios among the measures it calculates and interprets. The profitability group is ROE (return on equity), ROA (return on assets), gross margin, operating margin and net margin. The liquidity group is the current ratio, the quick ratio and the cash ratio.